Priya is prototyping a recipe app for iOS and has pasted her Anthropic API key into a Swift file so the app works in the simulator. With release approaching, she wonders whether that line can stay.

She uses Claude for Foundation Models, the beta Swift package that makes Claude a server-side model in Apple's Foundation Models framework on the OS 27 betas. The credential goes in the `auth:` parameter of `ClaudeLanguageModel`, which has three modes: `.appAttest(clientID:)`, which is recommended, `.apiKey`, and `.proxied(headers:)` for a developer's own backend.

```swift
// Simulator iteration
ClaudeLanguageModel(name: .sonnet5, auth: .apiKey("..."))

// Recommended; requires a physical device
ClaudeLanguageModel(name: .sonnet5, auth: .appAttest(clientID: "clid_..."))
```

The API key is useful while she iterates in the simulator. A bundled key can be extracted from a shipping app, though, so she should not release with one and should switch to `.appAttest` or `.proxied` first.